A backend developer hands Claude a multi-hour refactor in Slack, steps away overnight, and worries that half-finished work will be gone in the morning.

With Claude Tag, Claude working inside Slack, what survives idle time depends on where it lives. The conversation and its context survive for as long as the session is kept. Channel memory survives. Work that was pushed, posted, or opened as a pull request survives in the external system. Files that exist only in the sandbox, the cloud computer where Claude runs commands, do not survive, though Claude recreates them if asked.

For long tasks, the developer should ask Claude to save deliverables somewhere durable while the work is still running:

```
@Claude push your branch and post drafts in this thread as you go.
```